Inclusion and exclusion criteria, lifestyle considerations, screen failures, and strategies for recruitment and retention are grouped in one part of a clinical trial protocol, Section 5 (Study Population). The overall design, the scientific rationale for that design, the justification for dose and the end of study definition are grouped just before it, in Section 4 (Study Design). Both groupings come from the template that the clinical-trial-protocol skill carries in Anthropic's anthropics/healthcare repository, the file `FDA-Clinical-Protocol-Template.md`.